When the eval score of a Claude-powered app moves after several rounds of edits, the developer should be able to say which edit caused the movement and to look up everything attempted so far. Tracing each effect to its change, and keeping a clean record of attempts, are both part of disciplined eval hill-climbing, the iterative improvement workflow that `/claude-api hillclimb` runs.